**Manage access** on the Claude Enterprise smart reports page remains a required step when the **Smart Reports delegated admin** permission comes from one of the organization's own roles rather than the automatic one. Each person has to be added there, and someone has to choose what they can report on: groups, departments, or cost centers. Owners, Primary Owners, and custom roles with both the **Analytics** and **Identity & Access** permissions can do this.